**Showing whether Claude is working, and how many tools it has called**

To display text such as `busy 3` or `idle 3` next to the Claude Code prompt, a JavaScript mod uses two hooks. One adds to a counter on every `tool.call` event and calls `$.ui.invalidate('ui.render')` so the number refreshes. The other builds the label and returns `next(e)` if it exceeds `e.props.maxColumns`. That second hook filters on `BesidePrompt`, a render site needing v2.1.331 or later and, in the terminal, `/tui fullscreen`.

```javascript
let calls = 0

on('tool.call', async ($, e, next) => {
  calls += 1
  // Redraw with the new count
  $.ui.invalidate('ui.render')
  return next(e)
})

on('ui.render', { component: 'BesidePrompt' }, async ($, e, next) => {
  const { Text } = $.ui.resolve(e)
  const status = (e.props.isWorking ? 'busy ' : 'idle ') + calls
  // Pass the event on when the status is too wide
  if (status.length > e.props.maxColumns) return next(e)
  return Text({ children: [status] })
})
```